**The intake for a new matter asks for the client and the counterparty, so I figured the employment-legal plugin is screening for conflicts of interest behind the scenes. Is it?**

No, the matter-workspace skill runs no conflicts check. That skill, part of the employment-legal plugin in Anthropic's claude-for-legal repository, treats conflicts as the practitioner's or firm's job. The intake interview started by `/employment-legal:matter-workspace new <slug>` does ask for the client, the counterparty and related matters, but it only captures what you declare and writes it to the matter's `matter.md` file. Having opened a matter workspace therefore says nothing about whether conflicts were cleared; that check remains with you or your firm.